Sign in with Claude, which is in beta, allows an app to be tested with up to 10 test users. Testing sits near the end of setup. After it, the developer verifies the app's domain and then publishes the app for review. Those last two steps can be skipped when the organization has invoiced billing or the app is limited to the developer's own organization.